The Canopy build plan in Anthropic's archived `riv2025-long-horizon-coding-agent-demo` repository gives the sample project management app a fetch-based API client, paired with React Query for caching and optimistic updates. Search is divided between server and browser. On the server, DynamoDB queries that use global secondary indexes (GSIs) do the filtering. On the client, MiniSearch provides an instant search experience.